Ingrid maintains an in-house wrapper around an MCP client. Some servers answer slow calls only with a direct reply, others can also be polled, and she needs one function that works with both.

The non-normative TypeScript pseudocode in SEP-1686 (Tasks), the Model Context Protocol proposal created 2025-10-20, models this in `PendingRequest.result()`:

```typescript
if (!onTaskStatus || !this.taskId) {
  return await result;
}

return Promise.any([
  result,
  (async () => {
    await this.protocol.waitForTask(this.taskId);
    return await taskHandler(this.taskId);
  })(),
]);
```

With no `onTaskStatus` listener or no task ID, the method simply blocks for the direct result. Otherwise `Promise.any` returns whichever succeeds first, or a failure if both fail. One path is the direct result; the other waits for a `notifications/tasks/created` notification with that task ID and then polls through `taskHandler`. The sketch targets the v1 SDKs and the experimental tasks feature in the `2025-11-25` specification.